**Briefing: What the BioRender Connector Adds to Claude**

*What it is.* The BioRender connector is an entry in the Claude marketplace, and its listing offers an "Add to Claude" button. From within Claude, it allows a user to look through the BioRender library, retrieve files of their own, and create new scientific figures.

*Tools.* A tool is a named operation that a connector makes available to Claude. The BioRender connector supplies six of them:

- `search-biorender`
- `render-figure`
- `custom-figure-get-preview-job`
- `custom-figure-create-session`
- `custom-figure-get-session`
- `custom-figure-confirm-preview`

Four of the six names begin with the prefix `custom-figure-`. Two of those four mention a session (`custom-figure-create-session` and `custom-figure-get-session`), and the other two mention a preview (`custom-figure-get-preview-job` and `custom-figure-confirm-preview`). The remaining tools, `search-biorender` and `render-figure`, do not carry the prefix.

*Where output appears.* According to the listing, "Results and previews appear right in your conversation." A user reviews them in the same Claude chat in which the request was made.

*Where editing continues.* Each item that the connector returns links back to BioRender. The link lets the user open that item in BioRender and carry on editing it there.